**PDF Viewer plugin: do local files work, or only URLs?**

Local files work, with one condition. The `view-pdf` skill of the PDF Viewer plugin, published in the GitHub repository anthropics/knowledge-work-plugins, supports local PDFs whose paths are under the client's MCP roots. The plugin runs on a local MCP server, and its `list_pdfs` tool, which takes no arguments, lists the available local PDFs and the allowed local directories. To open one, Claude passes the file path as the `url` argument of `display_pdf`, the tool that shows a PDF in the interactive viewer. That same argument also accepts an HTTPS URL.